Every time Kwame wants the sample agent to do a different job on his farm-sensor dashboard, he opens the script and hunts for a prompt string to edit. No edit is needed.

Anthropic's orchestration mode example, a Python Claude API program in which `claude-opus-5-6` can split work among parallel subagents, reads its task from the first command-line argument:

```python
task = (
    sys.argv[1]
    if len(sys.argv) > 1
    else "Explore the current directory, then give a thorough review: what it does, "
    "code-quality issues, and concrete improvements."
)
```

Kwame passes the request in quotes after the script name, so that it arrives as `sys.argv[1]`. With no argument, the fallback applies: explore the current directory and review its purpose, code-quality problems and concrete improvements. Either way, the agents run bash commands without a sandbox, so the directory and environment must be ones he is comfortable exposing.